**`stop_reason` value `stop_sequence`**

On the Claude API, a response whose `stop_reason` is `stop_sequence` was halted by a string registered in the request's `stop_sequences`. If that string is a sentinel, a marker such as `<CANNOT_REVIEW>` that the model was told to emit when it can't proceed, the value shows that the sentinel fired. With `r` as a response from `client.messages.create` in Anthropic's Python SDK:

```python
print(f"stop_reason={r.stop_reason}")
# stop_reason=stop_sequence
```